# Checklist: verifying a commerce-agents checkout

Use these checks on a clone of Anthropic's `commerce-agents` repository, from static checks to a live conversation.

**1. Lint, format, tests and the check script.** `requirements-dev.txt` adds pytest and ruff.

```bash
ruff check . && ruff format --check . && pytest && python scripts/check.py
```

**2. The wider run.** This repeats the line above and adds deploy dry runs and web builds.

```bash
python scripts/verify_all.py
```

**3. One live conversation.** An API key is required.

```bash
python scripts/smoke_chat.py --vertical travel
```

The travel vertical is the fictional ACME Travel. Its storefront has date-bound inventory and a `present_itinerary` extension, and its portal has an occupancy calendar and date-window rate moves. The retail vertical, ACME, covers different features: search, comparison, plans, cart, checkout and memory over the built-in components, with a portal for the digest, staged restocks and listing fixes, and an analysis delegate over a SQL view.

**4. The events.** On the Messages API runtime, `stream_turn` yields `text_delta`, `tool_call`, `ui`, `cart_update` (the merchant side uses `change_update`) and `turn_complete`. Memory extraction follows the turn through `await agent.update_memory(messages, session)`, which exists on this path only.

**5. Prompt caching.** Read `cache_read_input_tokens` from `turn_complete`, or from the line that each model call writes to its runtime's logger. A zero on the second turn means that the prefix changed.

**What CI does.** It installs from `requirements-dev.txt` on two Python versions and builds the eight web apps. It also checks that the package names stay unregistered on the public index, because the pin files install the packages from their directories and never from the index.